**Q: The job for our Claude Managed Agents agent changed and it now has to look things up online. The Java code has two `enabled(false)` lines I didn't write. Are those what I change?**

Yes. Those lines are per-tool configs on the agent toolset builder, `BetaManagedAgentsAgentToolset20260401Params.builder()`, and they turn off `web_fetch` and `web_search` respectively:

```java
.addConfig(BetaManagedAgentsWebFetchToolConfigParams.builder().enabled(false).build())
.addConfig(BetaManagedAgentsWebSearchToolConfigParams.builder().enabled(false).build())
```

Each web tool has its own config class, and setting `enabled` to true on it switches that tool on:

```java
.addConfig(BetaManagedAgentsWebFetchToolConfigParams.builder().enabled(true).build())
.addConfig(BetaManagedAgentsWebSearchToolConfigParams.builder().enabled(true).build())
```

Your case qualifies because the job description now calls for the web. For agents whose jobs don't, including general-purpose or open-ended ones, keep both values false.